**Which advisor do I pick now that my old one errors out?**

*I moved the request's model to Claude Sonnet 5.6 and left the advisor tool config alone. It names Claude Sonnet 5.5. Every call now fails with a 400.*

The advisor setting is the cause. The advisor tool is in beta, and Claude Sonnet 5.6 accepts fewer advisors: it returns a 400 error when the advisor is Claude Sonnet 5.5. Change the advisor to a supported model. Claude Sonnet 5.6 itself (`claude-sonnet-5-6`) is one such choice, so the same model can handle the request and serve as the advisor. If this edit changes the tools that you send, roll it out in new conversations.